Revoking the setup token doesn't change which Claude Enterprise MCP tunnel images need a TLS-intercepting forward proxy's certificate authority (CA). If the setup component created the running install's CA, keep choosing images as you would for an install with a setup token: `tunnel-gateway` when the tunnel client is exempt from inspection, and both `tunnel-gateway` and `tunnel-client` when all connections are inspected. Without the forward proxy's CA, a later setup run can fail.